**Switching the Compliance API on or off**

An organization that wants to turn the Compliance API on, or turn it off again, does so by changing its Compliance Settings through the Claude API. The desired state, `enabled` or `disabled`, is sent as `state` in a POST request, although turning it off may be rejected if one of the organization's features depends on it. The path for that request is `/v1/organizations/compliance_settings`, and the endpoint is named Update Compliance Settings.